Jira Cloud queries often need to refer to people or points in time without spelling out an account or a date. For people, there are `currentUser()` and `membersOf("group")`; for logins, `currentLogin()` and `lastLogin()`. Time is expressed with `now()`, `startOfDay()`, `endOfDay()`, `startOfWeek()`, `startOfMonth()` and `startOfYear()`. All ten are functions of JQL, Jira's issue search syntax, as listed by the jira-api skill in Anthropic's `claude-tag-plugins` repository.

```
assignee = currentUser() AND updated >= startOfWeek()
```